Checking what a server returns is worthwhile before wrapping its tools as custom tools in a Claude Managed Agents (beta) self-hosted sandbox worker. The worker posts each MCP response back as a tool result, and some MCP content cannot be expressed in that form. Such content shows up as an error, just as a tool error reported by the server does. A tool that replies with a spoken recording would hit this case, since audio blocks, like resource links, are MCP content with no tool result equivalent.